# Companion packages and major versions in the Anthropic SDKs

In TypeScript, C# and Java, Anthropic publishes a core SDK package along with companion packages, such as those named for Bedrock, Vertex and Foundry. A project that depends on both kinds has more than one version number to change when it adopts Claude API version `2026-10-21`.

The core package has to move because an SDK's requests use whichever API version was current when its major version was released. Leaving `2023-06-01` therefore means installing a new major version. The companions move in that same upgrade.

| Language | Core package on `2026-10-21` | Companion version |
|---|---|---|
| TypeScript | `@anthropic-ai/sdk` 1.0.0 | v1 |
| C# | `Anthropic` 13.0.0 | 1.0.0 |
| Java | `com.anthropic:anthropic-java` 3.0.0 | 3.0.0 |

**TypeScript.** The companions are `@anthropic-ai/bedrock-sdk`, `@anthropic-ai/vertex-sdk`, `@anthropic-ai/foundry-sdk`, `@anthropic-ai/aws-sdk` and `@anthropic-ai/google-cloud-sdk`. At v1 they require v1 of the core, while their earlier releases require a core below 1. When a companion is left behind, the package manager satisfies it with a second, older copy of `@anthropic-ai/sdk`.

**C#.** `Anthropic.Bedrock`, `Anthropic.Vertex`, `Anthropic.Foundry`, `Anthropic.Aws`, `Anthropic.GoogleCloud` and `Anthropic.Mcp` need `Anthropic` 13.0.0 at their 1.0.0 release. An earlier companion installs next to 13.0.0 without being blocked, but it can fail when it runs.

**Java.** The numbers match: version 3.0.0 of `anthropic-java-bedrock`, `anthropic-java-vertex`, `anthropic-java-aws`, `anthropic-java-foundry`, `anthropic-java-google-cloud` and `anthropic-java-mcp` goes with `anthropic-java` 3.0.0.

One exception limits these upgrades. Amazon Bedrock makes `2026-10-21` available only for Claude 4.7 and later models, so code calling a model numbered 4.6 or lower there stays on its current SDK version.